A platform engineer named Aiko notices that new Claude Code cloud sessions for her monorepo always spend eight minutes installing things, while a colleague's sessions start quickly.

Her environment's setup script, the Bash script that runs before Claude Code launches, is too slow to be cached. When setup takes longer than roughly five minutes, the environment cache isn't built. To get under that mark, she runs independent installs in parallel with `&` and `wait`:

```bash
#!/bin/bash
docker compose pull &
npm install -g @example/cli &
wait
```

If one download can't fit in five minutes on its own, she moves it into a SessionStart hook that launches it in the background. Cloud sessions are available on Pro, Max, Ultra, and Team plans, and for Enterprise users with a seat that includes Claude Code.